The founder of a telecoaching startup wants clients to attend sessions without leaving her website, and her contractor already has a mockup of a fully restyled meeting screen. They disagree about where to begin.

The Meeting SDK Web Client View preflight runbook, part of the Zoom plugin in Anthropic's knowledge-work-plugins repository, makes "Confirm Integration Surface" its first step. The team must confirm that the project is a Meeting SDK embed path for Web Client View, and not only a REST `join_url`.

Once that is settled, the runbook sets the order of work: choose the default, full UI first, and move to a custom UI after join and start are stable. For this startup, the contractor gets the standard Zoom interface joining and starting meetings reliably, and the restyled screen waits until then.